**Q: Just clicked Connect on the Datadog connector for Claude Tag. How can I tell it's working?**

Ask Claude. Go to a channel where the Datadog connector is on, start a new thread, and send:

```text
@Claude what can you access from this channel?
```

Claude replies with a list, and Datadog shows up in it once the connector is live. Use a fresh thread for this check, because new threads pick up the connector automatically, while in an existing thread you'd have to ask Claude to use Datadog by name.